**Editing the location will not move inference to the US**

A developer who wants Claude to process requests only in the US might try changing the location in the URL, or setting `ANTHROPIC_GOOGLE_CLOUD_LOCATION`. On Claude Models on Google Cloud (Anthropic managed), that is the wrong control. Location and the place where inference happens are two separate things, and the location belongs at `global`. US-only inference is chosen request by request instead: every call that needs it includes `inference_geo: "us"`.